**`relay authenticated` and `at capacity` in the tunnel client log**

`relay authenticated` and `at capacity` are the two lines to check in the tunnel client's log after a change to a Claude Enterprise MCP tunnel on Docker Compose. The first should be present, and the second should not appear. Any other result means finding the cause in the "Tunnel client errors" guidance. Read the log from the install's deployment directory:

```bash
docker compose logs tunnel-client
```